**Last week's agent output and the move to `closed` egress**

*Our self-hosted Claude Managed Agents sessions from last week are done, so I assume only active ones are at risk when we lock down egress on our Kubernetes install. Right?*

That assumption would cost you files. Moving an installed sandbox chart to `egress.mode: closed` permanently deletes `/workspace` files for every session, finished ones included. Work in this order:

1. Let running sessions finish.
2. Copy out the files that you need.
3. Follow "Remove the sandboxes of earlier sessions", a step in the egress gateway's install instructions.
4. Apply the edited `cma-values.yaml`:

```bash
helm upgrade cma kubernetes/chart --namespace cma -f cma-values.yaml --wait
```